**Format and size of a project document**

A front-end developer building a preview pane for Claude project documents has two questions: how many formats must the pane render, and what does the reported size count? The `DocumentMetadataResponse` object in the Claude Compliance API, returned by the project document `/metadata` endpoint, answers both.

Its `mime_type` field gives the MIME type of the document content and is always `"text/plain"`, since the content is always plain text. One plain-text view is enough. Its `size_bytes` field is a number giving the size in bytes of the content when UTF-8 encoded, so it counts bytes rather than characters. To compute the same measure from the `content` string that the content endpoint returns, she encodes it first:

```python
size = len(content.encode("utf-8"))
```